The Super Bowl question in the Claude Cookbook recipe "Building evals" (March 3, 2024) asks, "Who won the super bowl in 2024 and who did they beat?" A code comment marks it as one that Claude should get wrong, since the event came after the model's training cutoff. The recorded output said that the game had not taken place yet, while the golden (reference) answer names the Kansas City Chiefs defeating the San Francisco 49ers. The recipe's code sets `MODEL_NAME` to `claude-opus-4-8`, but the recorded reply carries no model label.